An IT administrator at a small machine shop is short on time and offers to run a new maintenance-system link through the maintenance supervisor's own account, since it already has the right permissions.

Claude for Manufacturing, Anthropic's plugin of plant-floor skills, rules this out in its custom-connector skill. The skill asks for a dedicated integration user and never someone's personal login. It gives two reasons. Access tied to a person breaks the day that person changes roles or leaves, usually at the worst possible moment. It also cannot be revoked cleanly: cutting off the connector would lock the supervisor out of everything else he uses the same login for. A dedicated integration user for the maintenance-system link is what the skill calls for here.